How old is this table? Readers of a construction company's internal wiki keep asking, so the developer of a wiki plugin stamps each row of Claude security controls with the wiki server's own clock and titles the table "All security controls."

Both choices can be improved. The Security posture endpoint of Claude Platform's Compliance API (`GET /v1/compliance/organizations/{organization_id}/security_posture`) evaluates the controls at the time of the request and reports that moment itself, in the top-level `evaluated_at` field. The value is an RFC 3339 string in UTC, such as `2027-02-09T09:00:02.417305Z`, and it applies to every control in the response. One "Evaluated at" line above the table is therefore enough, and it should be cached together with the rows.

The title overstates things, because the response has an entry for most of an organization's security controls and not necessarily all of them.